Someone who wants to turn an idea into a slide presentation, a document, a social media post or a website while working in Claude can look to a plugin in the Claude marketplace on claude.com. That plugin is Gamma. The marketplace entry presents it as a way to create all four formats with AI, starting directly from Claude.